The certificate authority (CA) certificates of a Claude Enterprise MCP tunnel are what Anthropic checks the organization's proxy against. In the TLS session, which encrypts traffic from Anthropic to that proxy, Anthropic verifies the proxy's server certificate using the tunnel's CA certificates that are neither revoked nor expired. A tunnel with no CA certificate gets no connection from Anthropic. The organization keeps the private keys of both the CA and the server certificate.